**Q: I'm new to mods. Mine works interactively, but under `claude -p` I get back an object with a `drop` field. What is that?**

The run refused your call. A `claude -p` run or an Agent SDK session can refuse calls from a Claude Code mod, and the shape of the refusal depends on the method:

- `$.prompt.submit` resolves with `{ drop: '<reason>' }`, for example `{ drop: 'the run reached its --max-turns limit' }`.
- `$.command.run` rejects with an error whose message ends with the reason.
- `$.agent.spawn` resolves with `{ deny: '<reason>' }` and starts no subagent.

These are the same results the calls give when refused after an interruption, with a different reason filled in. Read the reason text, because it determines whether a retry can work.